**Troubleshooting: the Claude API response stops at `tool_use` with no final answer**

*Symptom.* A Messages API response has `stop_reason: "tool_use"` and the user's question is still unanswered.

*Meaning.* Claude has called a client tool, which is a tool that your application must execute. The response holds at least one `tool_use` block describing the call. Run the operation in your code, then send a second request with a `tool_result` block so that Claude can reply.

*If you expected everything in a single response.* That pattern belongs to server tools, which Anthropic runs. In the Python SDK, for instance, passing `tools=[{"type": "web_search_20260209", "name": "web_search"}]` to `client.messages.create` with `model="claude-opus-5-6"` and `max_tokens=4096` has the search run on Anthropic's infrastructure, with cited results returned in that response.

*If the request mixes both kinds.* Check whether Claude called the server tool in the same group of parallel tool calls as one of your client tools. That case is the exception to getting server tool results directly with nothing to handle. To ask for a maximum of one call per turn, set `tool_choice={"type": "auto", "disable_parallel_tool_use": True}`.

*If you want to stop handling the exchange by hand.* The SDK's tool runner executes your tools and returns their results automatically. When the tools you need are on a Model Context Protocol (MCP) server, you can reach that server through the MCP connector, or write an MCP client of your own using the guide at modelcontextprotocol.io.